Lucía, an Owner of her startup's Claude organization, wants Claude to work on pull requests in a data pipeline repository. She can't find where repositories get registered, and she's watching costs closely this quarter.

PR Steward is turned on from **Organization settings > Claude Ship** (claude.ai/admin-settings/claude-ship). The **Repositories** table there lists each repository with its **Steward** setting. If the pipeline repository is already in the table, there's nothing to add. Otherwise, she clicks **Add**, connects her GitHub account if asked, and selects the repository.

One cost deserves attention: adding a repository can start Code Review there, and Code Review is billed. To change that, Lucía can set when reviews run or turn off Code Review for that repository.